**If I turn on cloud recording for a Zoom meeting, I'll get recordings of all the breakout room discussions too, right?**

No. According to the breakout rooms reference in the partner-built Zoom plugin (anthropics/knowledge-work-plugins), cloud recording records the main session only, so conversations inside breakout rooms are left out of it. Local recording works differently but is also limited: it captures just the room that the person recording is in. Being the host doesn't get around this, because a host cannot record breakout rooms they are not in.